The Colosseum and the Eiffel Tower are the two iconic landmarks that one plugin listing in the Claude marketplace names to mark one end of its range, with "hidden local gems" at the other end. Culture, food, adventure and nature are the categories of experience it mentions, followed by "and more". These claims come from the listing for GetYourGuide, the plugin tagged "Book Tours & Activities".